Kenji's support tool pastes customer emails straight into prompts sent through the Claude Agent SDK for Python. He realizes that a customer could write something like `@notes.txt` or begin a message with a slash, and the CLI might read a file or run a command in response.

Version 0.2.158 added `ClaudeAgentOptions.verbatim_prompts` for this situation. It defaults to `False`. When set to `True`, user messages reach the CLI exactly as written, with no `@path` file expansion and no slash-command dispatch, so untrusted text inlined into a prompt cannot trigger unintended file reads or command execution.

```python
options = ClaudeAgentOptions(verbatim_prompts=True)
```

The option works with `query()`, `ClaudeSDKClient.connect()` and `ClaudeSDKClient.query()`, for both string and async-iterable prompts. It requires CLI 2.1.248 or later; on older CLIs a warning is logged, so Kenji should confirm his CLI version.